A cloud administrator at a logistics company must charge each department for its own Claude Code usage. The company has set up separate model deployments with its cloud provider, but so far the administrator has only been emailing developers the names and hoping they pick the right one.

The `modelOverrides` setting in Claude Code removes the guesswork. Administrators use it on Amazon Bedrock, Google Cloud's Agent Platform and Microsoft Foundry to route each model version to a specific inference profile, version name or deployment. The usual reasons are governance, cost allocation and regional routing, and cost allocation is this administrator's case.

The setting is an object that maps an Anthropic model ID, such as `claude-opus-4-6`, to the provider's ID for the chosen target. Once it is in a settings file, each entry in the model picker uses its mapped value when calling the provider API.